**Ticket says "have the Claude Managed Agent submit its fix for review on GitHub." Which capabilities do I have to wire up for that?**

Two of them. The first is a `github_repository` resource, an entry in the session's `resources` list that clones the repo into the container. It gives the agent the files and git access, and nothing beyond that. The second is access to the GitHub MCP server, which provides the `create_pull_request` tool that actually opens the PR.

A session in Claude Managed Agents that only mounts the repository can edit, commit and push a branch, provided its token has write permission. It still cannot generate the pull request, because that step comes from the MCP tool.